Only one failure from a Claude Plugins API upload confirms that the files were kept: a `503` carrying `error_code: "registration_pending"`. Doubt remains after silence or any other `5xx`, where the upload might have been stored. Storage is very unlikely after `404` or `409`, and it is ruled out after `400`, `401`, `403`, `413` or `429`. These conclusions apply to a single Create a plugin or Create a version request, not to a series of attempts sent by SDK retries.